**Review requests continue after Auto mode is removed**

Removing Auto mode from Claude Desktop leaves one source of review traffic on an LLM gateway. From version 19.28495.1 on, Claude tab sessions in **Manual** mode keep asking the model provider behind the gateway for its safety review of Claude's actions, whether or not Auto mode is available to users. An administrator who turned off **Allow Auto mode** by setting `autoModeEnabled` to `false` should therefore still expect these requests to reach the gateway and the provider.